An operations lead at a translation agency uses Sonnet 5 to draft thousands of short texts each week. Her staff complain about waiting for responses, and she wonders whether switching to the newer version would help without raising the bill.

Anthropic describes Claude Sonnet 5.5 as a clear upgrade over Sonnet 5 and makes two numerical claims about it. Claude Sonnet 5.5 generates output more than 30% faster, and it costs up to 30% less for most work.

The saving does not come from a lower rate. The per-token price stays the same as for Sonnet 5, at $2 / $10 per million tokens. She should read the cost figure with its conditions: "up to 30%" is a ceiling, and Anthropic states it for most work, not all work. To switch, her team sets the model to `claude-sonnet-5-5`.